A federation rule's workspace set, in Claude Platform's Workload Identity Federation (WIF), is the group of workspaces in which the rule can mint tokens. It starts with the create request, which must include either `workspace_id` or `applies_to_all_workspaces: true`. Afterwards the Admin API manages it through these calls:

```
GET    /v1/organizations/federation_rules/{rule_id}/workspaces
POST   /v1/organizations/federation_rules/{rule_id}/workspaces
DELETE /v1/organizations/federation_rules/{rule_id}/workspaces/{workspace_id}
```